People who missed talks at Anthropic's event in London on 19 May 2026 could catch up afterward by watching recordings. There were 24 of these in total, and viewers browsed them by choosing a track. The event that produced this set of recorded talks was Code with Claude London.